**Troubleshooting: credential messages after moving to Claude API version `2026-10-21`**

These entries cover the Anthropic PHP and Ruby SDK releases for that API version, and the `ant` CLI 2.0.0.

**`flag provided but not defined` from `ant`.** The command still passes `--api-key` or `--auth-token`. Both flags are removed, after printing deprecation warnings since v1.27.0. For a key, use `ANTHROPIC_API_KEY`, `--api-key-stdin`, or `ant auth login`. For a token, use `ANTHROPIC_AUTH_TOKEN` or `--auth-token-stdin`.

**`ArgumentError` from Ruby's `Anthropic::Client.new`.** Two or more of `api_key:`, `auth_token:`, `credentials:`, and `config:` were given values other than `nil`. Keep the one you want sent. Older releases raised only when `credentials:` and `config:` came together.

**`Anthropic\Core\Exceptions\AnthropicException` from PHP's `new Client()`.** Check `ANTHROPIC_PROFILE`. If it names a missing or invalid profile, construction now fails, where earlier versions skipped it.

**`\InvalidArgumentException` in a PHP app behind a gateway.** The app passes `apiKey` and `authToken` together. Pass only the gateway token as `authToken` and add `X-Api-Key` in a middleware. The gateway should strip its `Authorization` header before forwarding, since the Claude API expects one credential per request.

**`Anthropic: ANTHROPIC_API_KEY and ANTHROPIC_AUTH_TOKEN are both set. Using ANTHROPIC_API_KEY.`** No credential was passed and both variables exist, so the client chose the key. Ruby prints this once per process on standard error through `Kernel#warn`. PHP writes it through `error_log()` once per process, which on a web server means once per request. Unset whichever variable you don't use.